**Q: Can Claude crop the full-size image my MCP tool returned in Claude Code? I thought it only ever had the downscaled version.**

It can, on Claude Code v2.1.283 or later. Besides showing Claude an inline copy, which may be scaled down or compressed, Claude Code stores the image's original bytes in the session's `tool-results` directory under `~/.claude/projects/` and tells Claude the file path. With that path, Claude can use tools such as Bash to crop the full-resolution file, convert it, or reuse it.

Your assumption does hold when session persistence is off. If you use `--no-session-persistence` or `CLAUDE_CODE_SKIP_PROMPT_HISTORY` to disable it, Claude Code creates no image file, and the inline copy is all Claude gets.